**Before restock writes any orders, what do I get to see and change?**

The `restock` skill in Anthropic's Small Business plugin has an approval gate on the buy list. Before anything is drafted, it tells Claude to show the total dollars and the number of items about to stock out. As the owner, you can approve the list as it stands, trim it, or change quantities. Each line shows the item's velocity, days of cover, lead time, quantity, and cost. The skill includes those figures on every line so that the decision takes a minute and does not require rebuilding the numbers.